Counsel who want a thorough demand-letter intake on every matter can get it by adding the `--full` flag, which runs the complete intake whatever the materiality heuristics would say. Without the flag, the strategic questions appear only for material demands, while the eight core questions are always put to the user. This adaptive design belongs to `/demand-intake`, a skill in the litigation-legal plugin of Anthropic's claude-for-legal GitHub repository.